A restaurant's shift planner on Claude Opus 4.5 has a debug panel meant to show the model's reasoning, yet the panel is always empty and no request fails. The requests set `thinking.type` to `enabled` and end with this message, so that every reply opens the same way:

```python
{"role": "assistant", "content": "Proposed schedule:"}
```

A final `assistant` message like this one is a prefill. On Claude 4.5 and earlier models, sending a prefill together with extended thinking causes no error. The Claude API treats thinking as off, and the response contains no `thinking` block, which explains the blank panel.

To stop the prefill from switching thinking off, remove it, end `messages` with a `user` message, and describe the opening in the system prompt. That instruction doesn't guarantee how the response starts, so check the text in code. Claude Opus 4.5 is deprecated on Anthropic-operated platforms.